An internal auditor has used Claude to gather answers from a set of PDF reports and now needs to check them and get the results out in a form he can file. He asks which tools cover that later stage of the work.

The CiteLLM connector, available in the Claude marketplace, lists five evidence and export tools:

```
citellm_review_evidence
citellm_validate_evidence
citellm_export_pdf
citellm_export_report
citellm_export_xlsx
```

CiteLLM says that users can approve or flag each answer and then export a highlighted PDF or an evidence report for an audit trail, which fits the auditor's goal.

Three further tools sit alongside these: `citellm_list_templates`, `citellm_save_template` and `citellm_usage`. Together the eight make up part of CiteLLM's 15 tools; the other seven are named for uploading, reading, searching, refreshing access to and deleting PDFs.